**My MCP server errors out in Claude Code and I can't tell why. Was there ever a flag for more detail?**

Claude Code 0.2.31, released April 2, 2025, added an MCP debug mode for this purpose. Running with the `--mcp-debug` flag gave more information about errors from MCP (Model Context Protocol) servers:

```
claude --mcp-debug
```

Keep it distinct from the similarly named `--debug` mode, which was introduced later, in version 0.2.117 on May 17, 2025. The `--mcp-debug` flag was the one announced specifically for MCP server errors. If the trouble involves slow startup, note that version 0.2.41 (April 2, 2025) made the MCP server startup timeout configurable through the `MCP_TIMEOUT` environment variable.